Crossword clues vary a lot in difficulty, so a puzzle-hint app has long capped how much Claude may reason per clue by sending a number with each Claude API request. The developer switches the app to a Claude 4.7 model, and every request comes back as a 400 error.

The number travels in `budget_tokens`, the extended thinking parameter, and Claude 4.7 and later models return a 400 error when they receive it. Picking a different value does not address the cause, so the parameter has to come out of the request.

Adaptive thinking is the replacement, and it is the recommended configuration on Claude 4.6 and later models. With adaptive thinking, effort controls how deeply Claude thinks. The hint app can express its easy-versus-hard distinction through effort once the token number is gone.